**Q: How can I tell whether my MCP servers actually connected in Claude Desktop? I'd rather not guess by asking Claude to try a tool.**

Claude Desktop gives you two places to look. The quick one is in the chat itself: click the "+" button at the bottom of the chat box and select "Connectors". That view lists the MCP (Model Context Protocol) servers that are connected, along with the tools each one provides. The other is Developer settings, found under Desktop app, which shows connection status and lets you read the logs for any MCP server. Use "Connectors" to confirm which tools are available, and Developer settings when you want the logs.